# Decision guide: Claude Code's HIPAA settings example on computers that run Claude Desktop

The sample `settings-hipaa.json` in the anthropics/claude-code repository also governs local sessions in the Code tab of Claude Desktop and, by default, Cowork. Those uses require Claude Desktop v2.19675.0 or later. These questions identify what will change for a team before deployment.

**Do developers rely on plugins that Claude Desktop manages?** When `disableSideloadFlags` is on the computer, Claude Desktop passes none of them to Code tab or Cowork (local mode) sessions.

**Do they rely on skills enabled for their claude.ai accounts?** Under the same setting, Code tab sessions start without those skills.

**Do Cowork (local mode) tasks ask before edits and write to connected folders?** If so, add allow rules for those folders. Until they exist, Claude can't write there under `allowManagedPermissionRulesOnly`.

**Do developers keep their own permission rules?** `allowManagedPermissionRulesOnly` ignores the allow, ask and deny rules in their settings files. It also hides the always-allow choices in permission prompts.

**Where will customization come from instead?** Hooks, MCP servers, permission rules, plugins, skills and agents come from managed settings. Besides the two keys above, the file uses `allowManagedHooksOnly`, `allowedHttpHookUrls`, `allowManagedMcpServersOnly`, `allowedMcpServers`, `deniedMcpServers`, `strictKnownMarketplaces` and `strictPluginOnlyCustomization` for this purpose.

**Must everything be locked?** The sample stops short of that. Bundled skills and built-in agents continue to load, and so do hooks from plugins that managed settings force-enable. CLAUDE.md files and output styles aren't locked. The README calls the file a starting point and leaves each organization responsible for confirming that its configuration meets its own needs.